**Four mistaken beliefs about Safety Cases API access**

The Safety Cases API on Claude Models on Google Cloud (Anthropic managed) lives under `/v1/compliance/review/` and is guarded by five Google Cloud IAM permissions. These assumptions about it turn out to be wrong.

**"A Viewer can browse cases, since browsing is read-only."** `roles/claude.viewer` lacks all four read permissions, and so does `roles/claude.user`. Listing cases with `GET /v1/compliance/review/cases` needs `complianceReviewCases.list`, and opening one with `GET /v1/compliance/review/cases/{id}` needs `complianceReviewCases.get`. `GET /v1/compliance/review/notices` needs `complianceReviewNotices.list`, and `GET /v1/compliance/review/items/{id}` needs `complianceReviewItems.get`. Of the predefined roles, `roles/claude.admin` alone includes them.

**"Access is limited to my own workspace."** The compliance permissions authorize the API for all workspaces in the organization. For `complianceReviewItems.get`, this means the holder can see the prompts and responses of flagged messages no matter which workspace they came from.

**"Responding adds a note and leaves the case open."** A call to `POST /v1/compliance/review/cases/{id}/respond` closes the Safety Case. It requires `complianceReviewCases.update`, which is likewise Admin-only among the predefined roles.

**"All of this is logged automatically in one place."** Two log types are involved. Google Cloud records the `respond` route in Admin Activity audit logs. The four read routes, including views of flagged prompts and responses, go to Data Access logs. Those are off by default, so a team that wants a record of the reads has to turn them on.